**Skipped-hook transcript line and `claude plugin validate` in Claude Code 2.1.304**

The skipped-hook transcript line is an addition in Claude Code 2.1.304. It appears when a plugin that runs first skips one of the hooks of the user's mod, and it names both the event and the plugin. The same release removed from `claude plugin validate` the notes that predicted where a mod's hooks would run.